**The `--on-work` flag changes who passes the secret**

`ant beta:worker poll` treats a work item's secret, the credential Anthropic issues for one session, differently with and without `--on-work`. Without the flag, this self-hosted worker for Claude Managed Agents (beta) claims and runs sessions in one process and passes the secret along itself, as `EnvironmentWorker` with `run()` (Go: `Run()`) does. With the flag, your script stands between the claim and the worker, so forwarding becomes your job. An SDK poller puts your code in the same position. Send the secret only into the sandbox that serves that session.